**Found a `202` in the `mcp-proxy` log from earlier today. Good enough to sign off on our Claude Enterprise MCP tunnel?**

The code is fine, but the timing isn't. `200` and `202` are both passing values for the `status` field on a `request completed` line, with one condition: the line has to date from the time of the test request. An entry from hours ago says nothing about the call you're checking now. Have a signed-in member ask Claude to use one of the connector's tools, then run this on the Docker Compose host within 2 minutes:

```bash
docker compose logs --since 2m mcp-proxy | grep "request completed"
```

Sign off when the line carrying the connector's hostname in `request_host` shows `200` or `202` for that call.